Bug reports for a wedding-speech drafting app tend to read "the toast came out strange." To investigate, the developer keeps a side log file of what passed between the app and Claude, then matches it by timestamp against the Python service's monitoring records.

The Anthropic Python SDK can record content in its OpenTelemetry spans, the records it produces for traced calls. The switch is `content_mode`, set to `"content"`. It sits one level down in the client's `open_telemetry` option, inside the `traces` dict, and not beside `tracer_provider`.

```python
from anthropic import Anthropic
from opentelemetry.sdk.trace import TracerProvider
from opentelemetry.sdk.trace.export import ConsoleSpanExporter, SimpleSpanProcessor

provider = TracerProvider()
provider.add_span_processor(SimpleSpanProcessor(ConsoleSpanExporter()))

client = Anthropic(
    open_telemetry={"tracer_provider": provider, "traces": {"content_mode": "content"}}
)
```

The `tracer_provider` key names the OpenTelemetry object that creates this client's spans. With both keys set, the content of the Claude API calls is recorded in the spans themselves.